**Who can actually use Claude coupons and promos?**

*I keep seeing people mention discount offers for Claude's paid plans. Can anyone redeem those, or is there a catch?*

There is a catch. Coupons and promotions for Claude are generally only available to users who are trying out a paid Claude plan for the first time. If you have never held a paid subscription, you belong to the group these offers are aimed at. Someone who is paying now, or who paid at some earlier point, falls outside that group. One more limit applies separately: people who subscribe through an App Store, on either iOS or Android, are unable to take advantage of promotions at this time.